**The setting looks right, but users are still asked**

A systems administrator on a Team plan checks his settings and sees that sending email is already permitted without prompts. Staff still have to approve each message Claude sends.

He is dealing with the limit on 11 email-sending, calendar, automatic-reply and Teams messaging tools in Claude's Microsoft 365 connector, which stops Team and Enterprise users from choosing Always allow (letting Claude use a tool without asking). Two things are worth checking. The first is the date: an Always allow saved before November 9, 2026 doesn't end the limit until an admin saves it again. The second is the number of connectors: if the organization has more than one Microsoft 365 connector, the tool must be saved on each.

Once `outlook_send_mail` is saved again everywhere, users can choose Always allow for it. In HIPAA-enabled organizations, setting Always allow doesn't end the limit.